Following a colleague's example, a developer of a ski-rental booking agent pencils in Claude Mythos 5.1 as the model that Claude Sonnet 5.5 turns to for strategy. The colleague calls the Claude API, while this product is built on Claude Platform on AWS.

The platform matters. The advisor feature, where a working executor model consults a higher-intelligence advisor model, is in beta on Claude Platform on AWS for both the Messages API and Claude Managed Agents. Its models there are Claude Fable 5.2, 5.1 and 5; Claude Opus 5.6, 5.5, 5, 4.8, 4.7 and 4.6; Claude Sonnet 5.6, 5.5, 5 and 4.6; and Claude Haiku 5.5 and 4.5. Claude Mythos 5.2, 5.1, 5 and Mythos Preview are absent, although the Claude API lists them. Claude Fable 5.1 (`claude-fable-5-1`) is on the AWS list and is a valid advisor for Claude Sonnet 5.5.